Carmen permitted her research institute's git server for Claude Code plugin catalogs with a single hostname rule. Now analysts report that the catalogs stored on disk under `/opt/approved/` are refused.

Her rule is a `hostPattern` entry, and `file` and `directory` sources have no host, so they never match it. The managed-only `strictKnownMarketplaces` allowlist offers `pathPattern` to allow filesystem marketplaces alongside `hostPattern` entries for network sources:

```json
{
  "strictKnownMarketplaces": [
    { "source": "hostPattern", "hostPattern": "^github\\.example\\.com$" },
    { "source": "pathPattern", "pathPattern": "^/opt/approved/" }
  ]
}
```

The required `pathPattern` field is a regex that Claude Code matches anywhere in the `path` of `file` and `directory` sources. Starting it with `^` pins a prefix, so `"^/opt/approved/"` matches paths that start with `/opt/approved/` and not paths that only contain it.